A shared Remote Control session in Claude Code reveals more than the conversation and tool calls that every shared session shows. Recipients can see the contents of files Claude read on the sharer's computer during the session, including files outside the folder where the session started. They can also see text and screenshots of pages Claude opened through the Claude in Chrome extension during the session, including sites where the sharer is signed in.